**Why a new, code or shared Slack channel can't use per-message thread sessions**

Setting up a Slack channel in which Claude has never been used, and asking in that same request for a session under each top-level message, doesn't work in the beta Claude Tag API for Claude Enterprise organizations. The setup doesn't count as use. Code channels (those started from a parent channel) are excluded too, as are channels shared across workspaces or with another organization. The `reply_mode` type ruled out in all of these cases is `thread`, shown in claude.ai as **Start a thread session for every top-level message**.